A podcast production company is turning its show-notes writer, until now a direct Messages API call, into an agent on Claude Managed Agents. The old call asked Claude Opus 5.5 for quicker output with one field on every request, and the developer cannot tell where that field belongs now.

The field enables fast mode, which gives up to 2.5x higher output tokens per second at premium pricing. Its place depends on the product:

- **Messages API:** set `speed: "fast"` on the request.
- **Managed Agents:** set `speed: "fast"` on the agent's model object.
- **Microsoft Foundry:** leave `speed` out. The deployment sets the speed, so requests go to a deployment of a fast mode model such as `claude-opus-5-5-fast`.

For the new show-notes agent, the value moves from the individual request to the model object in the agent's definition.